# Glossary: names and fields in MCP tunnel logs

These terms appear in the logs of a Claude Enterprise MCP tunnel stack, which includes a tunnel client and a proxy.

**`relay`.** The tunnel client's word for Anthropic's tunnel endpoints. The line `relay disconnected, reconnecting` is normal, since Anthropic may close a connection whenever it needs to, for instance while deploying. The client reconnects unaided, and new requests travel over another open connection.

**`attempt`.** A value logged during reconnection. If it keeps climbing, handle the case as a tunnel client that never connects. Do the same when every connection has been down for more than 1 minute or a pod stops being Ready.

**`peer_addr`.** A field to read on the proxy warning `connection from a non-loopback address`. Docker Compose installs log that warning on every request, and it is expected when the field holds the address of the `tunnel-client` container. On Helm, the same warning means that something besides the pod's own tunnel client connected to the proxy. Confirm there that `networkPolicy.ingress.enabled` is `true` and that the cluster's network plugin enforces NetworkPolicy.

**`tunnel_domain`.** A field on the proxy error `refused inner TLS handshake`. Compare it with the tunnel's page in claude.ai; a difference calls for correcting the wrong tunnel domain or ID.

**`servers`.** A key in `config/tunnel-client.yaml` on Docker Compose. Each name under it needs a route in `config/mcp-proxy.yaml`, and adding the missing route fixes the proxy error `no route for host`.

**`check`.** The container in which a new Helm pod writes its startup errors. Proxy errors are otherwise read in the proxy's log, and a setting edited in response to one has to be applied to the install afterward.